**Fairly new to Go. I called `AsAny()` on a Claude batch result like an example showed, but I still don't have a string. What's the missing step?**

A second `AsAny()` call, one level further down. When you read Message Batches API results with the Go SDK, the first call, `result.Result.AsAny()`, tells you the outcome; for a successful request it gives an `anthropic.MessageBatchSucceededResult`. That value's `Message.Content` is a list of content blocks, and each block needs its own check to see whether it is text:

```go
switch r := result.Result.AsAny().(type) {
case anthropic.MessageBatchSucceededResult:
    for _, block := range r.Message.Content {
        if text, ok := block.AsAny().(anthropic.TextBlock); ok {
            fmt.Printf("[%s] %s\n", result.CustomID, text.Text)
        }
    }
}
```

Your string is `text.Text`, the `Text` field of the `anthropic.TextBlock`. The `ok` test skips blocks of other kinds.